Chen supports a hotel's lobby video kiosks, where staff swap headsets and webcams and the network goes through a proxy. He wants each kiosk to log hardware and connection changes. The kiosks use the Zoom Video SDK for Linux, whose C++ event interface `IZoomVideoSDKDelegate` has five device callbacks and four network callbacks, per the API reference in the partner-built Zoom plugin (anthropics/knowledge-work-plugins):

```cpp
// Devices
virtual void onMicSpeakerVolumeChanged(unsigned int micVolume,
                                      unsigned int speakerVolume) = 0;
virtual void onAudioDeviceStatusChanged(ZoomVideoSDKAudioDeviceType type,
                                       ZoomVideoSDKAudioDeviceStatus status) = 0;
virtual void onTestMicStatusChanged(ZoomVideoSDK_TESTMIC_STATUS status) = 0;
virtual void onSelectedAudioDeviceChanged() = 0;
virtual void onCameraListChanged() = 0;

// Network
virtual void onUserVideoNetworkStatusChanged(ZoomVideoSDKNetworkStatus status,
                                            IZoomVideoSDKUser* pUser) = 0;
virtual void onProxyDetectComplete() = 0;
virtual void onProxySettingNotification(IZoomVideoSDKProxySettingHandler* handler) = 0;
virtual void onSSLCertVerifiedFailNotification(IZoomVideoSDKSSLCertificateInfo* info) = 0;
```

Microphone and speaker volumes arrive together as two unsigned integers. `onSelectedAudioDeviceChanged()`, `onCameraListChanged()` and `onProxyDetectComplete()` take no arguments, so they give Chen only the event itself to log. The proxy setting notification passes a handler, and the certificate verification failure passes certificate information.